Grading criteria for a Claude Managed Agents (beta) outcome, a goal the agent iterates toward, can live in your code or in an uploaded file. Either way, write them in Markdown, make them explicit, and make each one gradeable apart from the others. If they sit in a Python string such as `RUBRIC_MD`, send `{"type": "text", "content": RUBRIC_MD}`. If they were uploaded, send `{"type": "file", "file_id": rubric.id}`. Whichever object you choose becomes the value of the required `rubric` field in the `user.define_outcome` event.